**How to create a custom role on a Claude Enterprise plan**

A custom role is a named set of permissions that decides which Claude features a member of an Enterprise organization can use. It applies only to members whose role is set to "Custom." Owners, Primary Owners, and custom roles with Identity & Access set to "Can manage" can create one.

1. Open Organization settings > Roles and click "Add role."
2. Type a name, such as "Developer," "Standard Access," or "Restricted."
3. Pick the groups that should receive the role.
4. On the Capabilities tab, switch individual capabilities on or off. To grant in bulk, set Capability access to "All capabilities," which covers everything including beta and research preview features, or to "All generally available," which covers every generally available capability.
5. On the Permissions tab, choose No access, Can view, or Can manage for each admin setting. These admin permissions open particular administrative areas, such as billing or privacy, to members without making them Owners.
6. On the Connectors tab, decide how the role treats the connectors your organization has added, such as Slack or Google Drive. The choices are Always allow, Always ask (formerly labeled Needs approval), and Blocked. One choice can cover all connectors, or you can customize it for a single connector or a single connector tool.
7. On the Models tab, select the models that the role may use. Three settings here are optional: a maximum effort level per model, a default model for the role, and a default effort level for the role.
8. Click "Save role."

A capability that is disabled at the organization level stays unavailable, even if the new role grants it.